**Troubleshooting embedding-based tool search for Claude**

These entries apply to the client-side pattern in the Claude Cookbook recipe "Tool search with embeddings" (November 24, 2025). It is written in Python with the `anthropic` SDK, sets the model to `claude-sonnet-5-5`, uses the beta header `advanced-tool-use-2025-11-20`, and gives Claude a `tool_search` tool that the application answers through embedding search.

**The loop prints "Unexpected stop reason" and quits.** The recipe's loop recognizes two values of `response.stop_reason`: `end_turn` completes the conversation and `tool_use` triggers tool handling. Every other value reaches the branch that prints the message, followed by the value, and breaks.

**No `tool_search` call appears in the log.** The recipe's own recorded runs look like this. Claude went straight to `get_weather` for a weather question and to `calculate_compound_interest` for an investment question in the first turn, then answered from the mock results in the second. Those two recordings therefore did not exercise the search step.

**Startup is slow.** Computing the tool embeddings again in every session costs time at launch. Cache them to disk so that later sessions can skip the recomputation.

**Search returns the wrong tools.** Two experiments are suggested. One is to swap the embedding model for a different or larger one, such as `all-mpnet-base-v2`. The other is hybrid search, which pairs semantic matching with keyword matching (BM25).

**The same searches recur.** Add a cache for the tool definitions that are used most often, which cuts down on repeated searches.